In Microsoft Foundry (hosted on Azure), Opus support for mid-conversation system messages stops at version 5.5. Claude Opus 5.5, Claude Opus 5 and Claude Opus 4.8 are listed, and Claude Opus 5.6 is not. The other three supported models are Claude Sonnet 5.6, Claude Sonnet 5.5 and Claude Haiku 5.5. The feature is used through the Messages API, by appending a message with `role` `"system"` to `messages` at the point where the instruction should start to apply.